**Sorting exercise: four services, three migration items**

An operations team runs four Messages API services and wants all of them on Claude Opus 5.6. The company has a Priority Tier commitment. Decide which of these items each service takes on:

- **Tokens:** raise limits and estimates to allow for higher token counts, and recheck costs and coordinates if the service sends images.
- **Capacity:** plan capacity without Priority Tier.
- **Headers:** remove beta headers that Claude Opus 5.6 doesn't need.

| Service | Current model | Tokens | Capacity | Headers |
|---|---|---|---|---|
| Chart reader (sends images) | Claude Opus 4.1 | Yes, with the image recheck | Yes | Yes |
| Contract summarizer | Claude Opus 4.7 | Not listed | Yes | Yes |
| Release notes writer | Claude Opus 4.8 | Not listed | Yes | Not listed |
| Support drafter | Claude Opus 5 | Not listed | Not listed | Not listed |

Each column ends at a different version. The token item covers Claude Opus 4.6, 4.5 and 4.1, where the same text can take more tokens on Claude Opus 5.6 even though each token costs less. The header cleanup reaches one version higher: Claude Opus 4.7, 4.6, 4.5 and 4.1. It is absent for Claude Opus 4.8, Opus 5, Opus 5.5 and the Sonnet models. The capacity item reaches higher again, covering Claude Opus 4.8, 4.7, 4.6, 4.5 and 4.1, and it concerns customers who hold a Priority Tier commitment.

"Not listed" refers to these three items only. The support drafter still has other changes to make, because Claude Opus 5.6 doesn't let it disable thinking or force a tool call.